An amateur astronomer's observing planner runs on Claude Opus 5.6 and calls a client-side forecast tool. Sometimes the telescope controller reports a fault while that call is still running, and the app inserts an operator instruction into the history at once. Those requests come back with a 400 error.

The instruction is a mid-conversation system message, a `role: "system"` entry in the Messages API `messages` array. When such a message carries content (`text`, `tool_addition` or `tool_removal` blocks), it may never sit between a `tool_use` block and its `tool_result`. It must also either precede an `assistant` turn or end the array, so a `user` turn directly after it is rejected too.

The planner should wait for the forecast, append the `user` turn holding the `tool_result`, and then add the system message as the last entry. Claude's next reply then follows it in the history.